**Every week someone from sales or product pings marketing with "can we sponsor this event?" or "who signs off on using the logo?" I'm so tired of retyping the same replies. Can Claude handle those in Slack?**

Yes, provided the answers are written in your team's connected docs. Claude Tag can answer marketing policy and process questions, such as whether the company can sponsor an event, who approves a use of the logo, or who owns customer stories. It replies in the thread where the question was asked. The channel needs a knowledge and docs connection, such as Google Drive, Notion or Confluence, so that Claude can answer from the docs where the policy is written. To see whether your intake channel has one, ask `@Claude what can you access from this channel?`, and have an admin add it if it's missing.